**Multi-round tool results (MRTR) in MCP**

Multi-round tool results, or MRTR, are a feature of the modern era of the Model Context Protocol, meaning the 2026-07-28 revision. With MRTR, a tool can return `input_required` where a final result would normally go. That response embeds one of three requests for the client: an elicitation, a sampling request, or a `roots/list` request. The client answers the embedded request, then sends the `tools/call` again under a fresh JSON-RPC id. The cycle repeats until the call reaches `complete`.